Does Anthropic's API keep anything when a request asks Claude to follow a JSON schema? Neither the prompt nor Claude's output is stored, but the schema is cached and can remain for as long as 24 hours after it was last used. Restrictions also apply to Covered Models. Under these terms, structured outputs have a zero data retention eligibility of "qualified".